**The command before the explanation**

A developer asks a Claude-powered shell helper how to undo a commit. What the developer will act on is the command; the background can follow. If the response opens with background, its earliest tokens give the developer nothing to use. Asking Claude to lead with the command and place the explanation after it makes the opening of the response useful. On the Claude API, this ordering belongs to the output shape, the format that the application specifies for Claude's answer.